When a Claude API request is refused, Ruby code can learn what kind of refusal occurred and read an explanation of it. First detect the refusal: in the Anthropic Ruby SDK, `message.stop_reason` equals the symbol `:refusal`. The structured information then comes from `message.stop_details`, whose `category` and `explanation` fields should be read after confirming that the object is present.

```ruby
if message.stop_reason == :refusal && message.stop_details
  details = message.stop_details
  puts "#{details.category}: #{details.explanation}"
end
```